**I spent the afternoon building a financial model with Claude in Excel. Now I need a summary deck, and I figure I'll have to paste everything in and describe the model from scratch. True?**

Not if cross-app mode is on. In this mode of the Claude for Microsoft 365 add-ins, enabled with "Let Claude work across files" in each add-in's Settings, relevant context moves between apps automatically, with no copying and pasting. Having worked on your Excel model, Claude already understands its structure and key outputs when you ask for a summary deck in PowerPoint or an investment memo in Word. Keep the workbook open and open the target presentation or document yourself, since Claude can't create or open files directly.